**Server-closed calls: what stops and what doesn't**

Closing a call is something the Claude Managed Agents (beta) server can do in an async tools session while the client is still executing that call, for instance at an interrupt. From then on the server ignores the client's result. The close doesn't halt the client's code, and a self-hosted worker can also still run the call. The signal to look for is the error result that the server writes for the call.